**Q: For first graders, how does the Claude for Teachers lesson-plan skill choose between a phonics lesson and a read-aloud lesson?**

The target standard settles it. For K–2 ELA lessons, the `k12-lesson-plan-creation` skill maps RF standards (Foundational Skills) to Lesson Type A, Phonics/Decoding. It maps RL/RI standards (Reading Literature / Informational) to Lesson Type B, Comprehension via Read-Aloud. The two types share a brief phonics review warm-up and differ in their primary focus, so a comprehension lesson still opens with a little phonics. If the standard doesn't make the type clear, lesson type is one of the few things the skill tells Claude to ask the teacher about.